Telemetry destinations, used by OpenTelemetry API tracing on Claude Platform, have a beta API of their own at the organization level. Destinations and their workspaces are handled with create, list, update, delete and test requests. Among the fields that come back in responses are `state` and `delivery_health`.